A newly promoted IT administrator was reviewing the configuration of her company's Claude setup and kept seeing the name `ci-deploy-bot` next to an ID starting with `svac_`. Nobody in the staff directory had that name, and she wondered whether it was a former employee's account with an odd label.

It is not a person. In the Claude API, this is a service account: a named non-human identity within the caller's organization. The name is a label for that identity.

She can inspect the identity with the Get Service Account endpoint, `GET /v1/organizations/service_accounts/{service_account_id}`, which returns fields such as `name`, `description` and `created_at`. The request requires an OAuth access token with the `org:admin` scope, obtained from `ant auth login --scope org:admin` or a workload identity federation rule. Admin API keys are not accepted.